`logLevel`, a client option of the Anthropic TypeScript SDK, keeps working when a custom logger is set: it decides which messages the SDK passes on to that logger. The logger then applies its own level and may hide more. With pino this matters, because pino's default level is `"info"`, which hides debug messages. Seeing everything requires `"debug"` in both places:

```typescript
import pino from "pino";

const logger = pino({ level: "debug" });

const client = new Anthropic({
  logger: logger.child({ name: "Anthropic" }),
  logLevel: "debug"
});
```